**Q: My fifth graders finish the lab and then the class talk goes nowhere. How does the `k12-lesson-plan-creation` skill have teachers run that conversation?**

In the grades 3–5 science structure of Anthropic's skill, this phase is the Sensemaking Discussion, which lasts 10–15 minutes. It begins as Think-Write-Pair-Share and then moves to whole-class talk. The teacher chooses the order of student responses, starting with simple observations and building toward mechanistic explanations, meaning ones that say how and why something happens. The teacher also pushes explicitly toward the crosscutting concept (CCC). The skill's science reference models this with cause and effect: "What pattern do you notice in your data? What does that tell us about cause and effect here?"